**We raised the sandbox idle setting. Is 2 minutes still enough?**

*Our Docker Compose rollback notes for self-hosted Claude Managed Agents say to pause 2 minutes before stopping anything, but we changed `CMA_SANDBOX_MAX_IDLE` after upgrading.*

Recalculate it, because 2 minutes is only the default result. The rule is to wait 1 minute longer than the `CMA_SANDBOX_MAX_IDLE` value in the new release's `.env`, the release you're leaving. If that value amounts to 5 minutes, you wait 6.

The pause gives idle sandboxes time to save their memory store files, so it belongs before the sandboxes are stopped. Once it has passed, run these commands in the new Compose directory:

```bash
docker compose stop sandbox
docker compose down
```